**Showing a teammate how a bug got fixed**

Priya, a backend developer, spent an afternoon working through a race condition with Claude Code in her terminal. A teammate wants to see the whole exchange, and she has been selecting chunks of terminal scrollback and pasting them into a chat message one piece at a time.

The `/export` slash command fits this need. Claude Code 1.0.44, released on July 7, 2025, added it as a quick way to export a conversation for sharing. Priya types it at the Claude Code prompt, inside the conversation she wants to pass along:

```
/export
```

The command was new in 1.0.44, so an older installation lacks it. Running `claude --version` in the shell shows which version she has installed.